`anthropic.BetaLimitedNetworkParams` configures limited networking for a Claude Managed Agents cloud environment in the Anthropic Go SDK. A pointer to it goes in the `OfLimited` variant of `BetaCloudConfigParamsNetworkingUnion`, which is the type of the `Networking` field on `BetaCloudConfigParams`. `AllowPackageManagers` permits package managers and `AllowMCPServers` permits MCP servers. Each is set with the `anthropic.Bool` helper.

```go
OfCloud: &anthropic.BetaCloudConfigParams{
    Networking: anthropic.BetaCloudConfigParamsNetworkingUnion{
        OfLimited: &anthropic.BetaLimitedNetworkParams{
            AllowPackageManagers: anthropic.Bool(true),
            AllowMCPServers:      anthropic.Bool(true),
        },
    },
},
```